An architecture firm presents new buildings in online webinars embedded on its own site. Attendees say the picture could be sharper, and Tomasz, the firm's web developer, wants to know how high the resolution can go.

The Zoom Meeting SDK Web Client View has two video quality options in `ZoomMtg.init()`, as documented in the Zoom plugin's Client View skill. `enableHD` turns on 720p video, and it defaults to `true` from version 2.8.0 onward. `enableFullHD` turns on 1080p for webinar attendees, and it defaults to `false`.

On version 2.8.0 or later, Tomasz already has the 720p option on without writing anything. The 1080p option has to be requested, and it is described for webinar attendees, which matches his audience:

```javascript
ZoomMtg.init({
  leaveUrl: '/meeting-ended',
  enableFullHD: true
});
```